**Worked example: refining a cost-anomaly analysis in Claude Cowork, then handing it to the team**

An infra lead is reviewing April's AWS bill with Claude Cowork, using a folder named `Infra / cloud-cost / 2026-04`.

She starts by fixing two parameters in her prompt. The comparison is the trailing three-month average, since one month alone is noise and three months form a baseline. The cutoff is "more than 20% over" trend, which shrinks a wall of numbers to a short list she can read.

To shape the draft, she drops a report she likes into the folder, and Claude matches its structure and voice. She also adds one instruction to the prompt:

```text
flag anything you're not confident about
```

When the draft arrives, those flags tell her where to look first.

Next she explains her team's own rules to Claude: how their tag scheme works and which spikes they have already accepted. That takes a few minutes of conversation. To keep those standards, she asks for a skill, a saved version of the task that can be run again by name:

```text
Make what we've done in this task so far into a skill called /cost-anomalies.
```

She reviews the skill and confirms it is saved, saving it herself if Claude hasn't.

Finally, she shares `/cost-anomalies` with her teammates. The skill carries the tag scheme, the threshold and the accepted spikes, so an engineer who notices odd spending halfway through the next month can run the same analysis without waiting for the bill to close.